**Q: Rounds are crawling. What actually limits how quickly I can iterate on my Claude app against an eval?**

The duration of each eval pass. Hill-climbing means making a change, running the full fixed eval and repeating, so the loop turns over only as fast as a pass finishes. Keep the runner's concurrency maxed out, up to your rate limit. That advice carries one condition: retries must back off with jitter, meaning that they wait before trying again and the waits are randomized. Without it, high concurrency becomes a liability in a shared-quota environment, where someone else's burst can turn into zero scores in your results. Get the backoff right first, then raise concurrency to the limit.